**We upload plugins from services in several languages and want exactly one request per call. What's the setting named in each?**

Set the retry count to `0` on the client that makes the Plugins API upload. The name varies by SDK:

| SDK | Setting |
| --- | --- |
| TypeScript, PHP | `maxRetries` |
| Java | `.maxRetries()` |
| C# | `MaxRetries` |
| Go | `option.WithMaxRetries()` |
| Other SDKs | `max_retries` |

Left at the default, the SDK can send one upload up to three times and show your code only the last response. The `ant` CLI also retries by default, and it has no option that turns retries off, so a script that uploads through the CLI cannot get one request per call this way.